With `dangerouslyAllowBrowser` set to `true`, the Claude TypeScript SDK adds a header that the Claude API requires on requests sent directly from a browser:

```
anthropic-dangerous-direct-browser-access: true
```

Running the SDK in a page this way puts the API key where the page's users can read it, and that exposure is acceptable only in certain cases. The option also can't get past organization or workspace settings that block browser requests, because those settings apply even when the header is sent.